# How to filter skill usage results

The Claude API's beta endpoint `GET /v1/organizations/analytics/skills` returns per-skill usage for a Claude Enterprise organization to an API key with the `read:analytics` scope. The `filter[]` query parameter narrows those results.

**1. Pick a dimension.** Five are supported: `product`, `rbac_group_id`, `share_status`, `skill_name` and `user_id`. Any other dimension returns 400.

**2. Write each entry as `dimension:value`,** using the form that the dimension expects.

| Dimension | Value |
|---|---|
| `product` | `chat_cowork_unified`, `chat`, `claude_code`, `cowork` or `office_agent` |
| `rbac_group_id` | tagged id (`rbac_group_...`) or bare group UUID |
| `share_status` | `organization`, `private` or `public` |
| `skill_name` | a skill name, matched case-insensitively |
| `user_id` | tagged user id (`user_...`), as emitted in responses |

The value `chat_cowork_unified` is accepted only where Chat and Cowork unified is available. The tagged group id is the one that appears in responses and in the spend-limits API.

**3. Repeat the parameter to combine conditions.** Entries on the same dimension are joined with OR, and entries on different dimensions with AND. Up to 100 entries fit in one request. This one returns organization-shared skills used in either Claude Code or Cowork:

```http
GET /v1/organizations/analytics/skills?date=2026-03-10&filter[]=product:claude_code&filter[]=product:cowork&filter[]=share_status:organization
```

**4. Interpret group filters by time of usage.** `filter[]=rbac_group_id:{id}` matches users who held that RBAC group at any point during each covered UTC day. Someone who left the group at noon still matches for that day. Membership on the day of usage decides the match, not membership at the moment of the query.